A tool that leaves its environment unchanged can say so in the TypeScript Agent SDK by setting `readOnlyHint: true`, overriding the default of `false`. For a tool that is not read-only, the fact that repeating a call with identical arguments adds no further effect is expressed with `idempotentHint: true`, which is `false` by default and carries meaning only while `readOnlyHint` is `false`. A label for people to read goes in `title`, `undefined` unless set. All three are `ToolAnnotations` given to `tool()`, and they are hints that clients should not base security decisions on.

```typescript
// extras argument of tool()
{ annotations: { title: "Search", readOnlyHint: true } }
```